**Q: Claude Enterprise at launch: what was in it?**

When Anthropic announced the Claude Enterprise plan on September 10, 2024, it listed four main things:

- An expanded 500K context window, meaning more material can be given to Claude to work with at once.
- More usage capacity.
- A native GitHub integration, so that teams could work on entire codebases with Claude. It was in beta for early Enterprise plan users that day.
- Enterprise-grade security features, such as single sign-on (SSO), role-based permissions and admin tooling, which Anthropic said help protect a customer's data and team.